**`spend_limit_reached` in gateway errors**

`spend_limit_reached` is an error code that the Claude apps gateway puts in a 429 response when a user has reached their spend limit. It was added in Claude Code 2.1.333 (November 30, 2026) and sits under the error's details:

```
error.details.error_code: spend_limit_reached
```

The code describes a limit reached by the user making the request, and it accompanies the 429 status.